**A Claude Code session changes models at launch or partway through**

If an admin disables a model in the claude.ai admin console while a Claude Code session is running on it, a message naming a replacement model can appear mid-session. The same message comes up at launch when `--model`, `ANTHROPIC_MODEL`, or the `model` setting points to a model the organization restricts. In either case this is the substitution notice, recognizable by the words `is restricted by your organization's settings` followed by the name of the model used instead.